**Finding the right support column for a tablet**

To look up what a tablet or Chromebook can do, use the platform it is paired with. Desktop Chrome stands in for Chromebooks, Windows desktop browsers stand in for Microsoft Surface, Android browsers stand in for Android tablets, and iOS Safari stands in for the iPad. Those four pairings describe browser support for the Zoom Meeting SDK for Web, as given by the browser support reference in the partner-built Zoom plugin for Claude.